Five different attestation concerns in Security posture can be monitored from one kind of activity. Whether you want alerts for risks being accepted, controls marked Failed, people off your allowlist making edits, one user changing many attestations quickly, or attestations ending on their own, Anthropic's sample SIEM (security information and event management) rules filter the Compliance API Activity Feed on a single `type` value and then add conditions. That value is `org_security_control_attestation_updated`.